# Six mistaken assumptions when provisioning an EFS bucket on AWS

Customer-owned storage for Enterprise Frontier Safeguards (EFS, in beta) needs three things in your AWS account: an Amazon S3 bucket, a KMS key and IAM roles. A single CloudFormation or Terraform setup file creates all three, and with your own tooling you create each yourself.

1. **"The bucket comes first."** Updating your AWS organization's policies is step one, and the bucket and key are step two. Step one is needed only if a resource control policy denies AWS STS actions to principals outside the organization.

2. **"Any region works, and we can relocate."** The choices are `us-east-1` (recommended), `us-east-2`, `us-west-2`, `eu-central-1`, `eu-west-1`, `ap-northeast-1` and `ap-southeast-2`. A bucket's region can't be changed later, and the key shares the bucket's account and region.

3. **"It's the workspace's customer-managed key."** The bucket's key is separate. The file makes it single-region with rotation on, and sets it as default encryption by key ARN with S3 Bucket Key on.

4. **"Anthropic belongs in the key policy."** Your account administers the key, and its policy names neither Anthropic nor the roles.

5. **"Object Lock guards the versions."** S3 Object Lock is off. Versioning is on, and the bucket policy denies permanent deletes of object versions under `slab/` and refuses requests without TLS. Lifecycle rules delete old versions under `slab/` and `media/` after 3 days, stop incomplete multipart uploads after 7 days, and clear leftover delete markers. Public access is blocked, and ACLs are off (`BucketOwnerEnforced`).

6. **"Bedrock can share it."** Don't use this bucket for Enterprise Frontier Safeguards on Amazon Bedrock.